**Q: My understanding is that Promptfoo limits you to the test types it ships with, and the Text-to-SQL cookbook shows CSV results because that's the only format. Is that so?**

Neither limit applies, according to the evaluation README of the Text-to-SQL with Claude cookbook in Anthropic's claude-cookbooks GitHub repository. It says that Promptfoo offers various built-in test types, which are covered in Promptfoo's docs, and that you can also define your own. On results, it says that Promptfoo supports various output formats. The cookbook's example command uses `--output ../data/results.csv`, but CSV is simply the format used there. In the cookbook's `promptfooconfig.yaml`, test cases are defined in the Tests section, while the Output section specifies the format and location of evaluation results.